Before a supermarket group signs off, its administrator wants an exact list of what a shelf-label writer may touch in the group's AWS storage. The label writer serves Claude through Amazon Bedrock, and the group will hold the S3 bucket and KMS key for its retained prompts and responses.

Enterprise Frontier Safeguards (EFS) calls for four permissions, which the end customer grants to the platform's AWS role:

| Resource | Actions |
| --- | --- |
| The bucket, only on `amazon-bedrock-retention-storage-validation/*` | `s3:GetObject`, `s3:PutObject` |
| The KMS key | `kms:GenerateDataKey`, `kms:Decrypt` |

The S3 actions are limited to that one path. This access lets the label writer save the bucket on the group's Bedrock project, which it does with `aws bedrock put-project-data-retention-storage`. The grant applies when the end customer holds the bucket and key.